**Q: I'm a junior associate and noticed that claude-for-legal's `/claim-chart` pays attention to words like "comprising." Why does that wording matter?**

That wording is the patent claim's transitional phrase. According to the `/claim-chart` skill in the litigation-legal plugin, it affects whether additional unrecited elements, meaning elements the claim doesn't list, defeat infringement. The skill sorts the phrases into three kinds: "comprising" is open, "consisting of" is closed, and "consisting essentially of" is semi-open. Claude is told to handle the transitional phrase in Step 1 of the patent workflow, when it parses the asserted independent claims into numbered elements.